Task 5 (Report Assembly) of the initiating-coverage skill delivers exactly one file, the equity research initiation report, named `[Company]_Initiation_Report_[Date].docx`. The skill, found in the equity-research plugin of Anthropic's anthropics/financial-services repository, tells Claude to hand over only this DOCX. It rules out executive summaries, "highlights" documents and any other extra files alongside the report.